Between school years, a robotics club's volunteer developer is wiping the machine that linked Claude to the club's parts-lookup tool. She may rebuild the link in autumn and wants to know which files are sensitive and which are safe to save.

In a Docker Compose deployment of an MCP tunnel, a Claude Platform feature in research preview, private keys and certificates live in `data/`. The tunnel token lives in `data/tunnel-token` under the programmatic flow, or in the shell environment under the manual flow, where deleting files does not reach it. After stopping the stack and archiving the tunnel, this command removes the stored files:

```bash
sudo rm -rf data
```

The `config/` directory and `docker-compose.yaml` contain no secrets. She can keep them to re-provision in autumn, or remove them as well.